# Self-check: Inference hooks fundamentals

Answer each question before reading the solution.

**1. Who can use Inference hooks, and what does a developer build?**
Only Claude Enterprise organizations have access. The developer builds an AI security server, an HTTPS service that Anthropic calls. For each governed request it gets a signed `POST` with the conversation transcript and returns an allow or deny verdict.

**2. What response does the simplest working server send?**
After draining the body, which may be megabytes long, it returns HTTP 200 with `Content-Type: application/json` and this body:

```json
{"action": "allow"}
```

**3. An administrator sets that server's public `https://` URL as the endpoint and tests the connection. What comes back?**
The **Test connection** result reports the allow verdict that the server returned, completing a first round trip.

**4. Does that success mean the server is ready to enforce?**
No. It still accepts every request, signed or not. Signature verification must come first.

**5. A colleague proposes a private-range address on port 8443 with a certificate from an internal CA. How many rules does that break?**
Three. The host must be publicly routable (private, loopback, and carrier-grade NAT ranges are refused at connect time), the port must be 443, and the certificate must validate against the public CA trust store.

**6. When is each frame sent?**
The prompt frame goes out once per governed inference request, before inference starts. With **Validate tool calls** on, a tool call frame precedes the running of any tool calls in a model response. With **Check files** on, a file frame precedes storage of a file that a file check covers. Anthropic waits for the response or the verdict timeout every time.